An IT administrator hears the same complaint from several teams: dashboards published from Claude Code load, yet none shows live data, even for people who linked their tools and approved access.

These dashboards are artifacts, live pages on claude.ai that call MCP connectors when someone views them. Connector calls from artifacts can be turned off for a whole organization. An Owner controls the **Enable artifact connectors** toggle in admin settings. When it's off, a connector-backed page still renders, but its live sections stay empty for viewers in the organization.

The administrator should ask an Owner to check that toggle. An Owner who wants to stop these calls across the organization uses the same toggle. Connector calls from artifacts are available on Pro, Max, Ultra, Team, and Enterprise plans and require Claude Code v2.1.209 or later.